**Claude's voice mode on Free and paid plans**

Claude's voice mode offers different things depending on the plan, according to Anthropic's beta update of July 23, 2026. On the Free plan it includes Claude Haiku, one connected tool (connected tools are services such as Gmail or Slack) and every available language. Paid plans add the other two models, Claude Opus and Claude Sonnet, along with all of the user's connected tools.